**Deploying skills through managed settings**

Managed settings let administrators deploy Claude Code skills across a whole organization. Each skill is placed in `.claude/skills/` inside the managed settings directory, and this is done on each machine. On Linux, for example, the resulting path is:

```
/etc/claude-code/.claude/skills/
```

Skills delivered this way are known as enterprise skills, and they take the highest priority.